**Our circuit breaker tripped during an outage. The Inference hooks server is healthy again and handles file frames fine, yet the breaker hasn't recovered. Why?**

Check whether the server answers prompts. After the Inference hooks circuit breaker trips, the recovery checks send only a prompt, never a file frame. If your AI security server doesn't answer that prompt, the breaker stays tripped until you turn **Enforce verdicts** back on.

Make the server return an allow or deny verdict for prompts even when its only job is screening files, which is a beta feature for Claude Enterprise organizations. The same change is needed for **Test connection**, because that button also sends only a test prompt.